An online chess school restricts its AWS KMS key to named workspaces on Claude Platform on AWS, by compartment ID and by workspace ARN. Extending the key to a new lessons workspace, a developer updates one list and moves on.

For customer-managed encryption keys (CMEK), the workspace joins every list in the policy before the key is attached. Its compartment ID goes in the `StringEquals` entry, and its ARN goes in each `aws:SourceArn` array, including the one on the `kms:DescribeKey` statement. Workspaces already attached stay listed. The encrypt and decrypt statement's condition becomes:

```json
"Condition": {
  "StringEquals": {
    "kms:EncryptionContext:anthropic:compartment_uuid": ["<EXISTING_COMPARTMENT_UUID>", "<NEW_COMPARTMENT_UUID>"]
  },
  "ArnLike": {
    "aws:SourceArn": [
      "arn:aws:aws-external-anthropic:<REGION>:<AWS_ACCOUNT_ID>:workspace/<EXISTING_WORKSPACE_ID>",
      "arn:aws:aws-external-anthropic:<REGION>:<AWS_ACCOUNT_ID>:workspace/<NEW_WORKSPACE_ID>"
    ]
  }
}
```

The ARN ends in the workspace ID, which starts with `wrkspc_`, and not in the compartment ID.